**Q: Who is behind skills.sh? I assumed it was an Anthropic site.**

It was built at Vercel, not Anthropic. Vercel is a platform that developers use to build and deploy web applications and agents, and its Chief of Software, Andrew Qu, created skills.sh. Anthropic's part is the layer underneath: it published Skills as an open spec, and skills.sh is a registry that sits on top of that spec. Developers go to skills.sh to discover agent skills, install them and pull a local copy into their own codebase. Qu draws the line himself in an interview with Anthropic: "Anthropic published Skills as a spec, and skills.sh is the part I built on top."